Many beta types in the Anthropic C# SDK for the Claude API announce themselves with a prefix, such as `BetaMessage` and the `BetaTool*` classes, but some keep the same name on both sides. `MessageCreateParams` is one such type. Another exists in `Anthropic.Models.Messages` for `client.Messages.*` calls and again in `Anthropic.Models.Beta.Messages` for `client.Beta.Messages.*` calls: `Speed`. The client path being called decides which namespace to take it from.

```csharp
// For client.Beta.Messages.* calls: Speed and MessageCreateParams both come from here
using Anthropic.Models.Beta.Messages;
```